# Decision guide: inline values or references in a deployment request

Several fields of Create Deployment (`POST /v1/deployments`, in the Claude API's beta Managed Agents) can be written in more than one form. A deployment sets up the sessions created from it, and its `initial_events` reach each session right after creation.

**Which agent version?** If the most recent version is the one you want, pass the agent ID string as `agent`, which pins the latest version. To deploy a particular version, pass an `agent` object with both id and version specified. Neither form works for an archived or nonexistent agent.

**Where is the image or document?** Blocks inside a `user.message` event take a `source`:

| What you have | Image `source` | Document `source` |
|---|---|---|
| Raw bytes | `base64` with `data` and `media_type`, such as "image/png", "image/jpeg", "image/gif" or "image/webp" | `base64` with `data` and `media_type`, such as "application/pdf" |
| A web address | `url` | `url` |
| An uploaded file | `file` with `file_id` | `file` with `file_id` |
| Plain text | Not offered | `text` with `data` and `media_type` "text/plain" |

Document blocks can also include a `title` and a `context` string with extra information for the model. Both are optional.

**How is the rubric supplied?** A `user.define_outcome` event needs a `rubric`, the instructions for grading the outcome. Choose `type: "text"` to write it inline as `content`, up to 262144 characters of plain text or markdown that the grader treats as freeform. Choose `type: "file"` with a `file_id` when the rubric was uploaded through the Files API.